Omar's team assistant stores calendar lookups for an arbitrary five minutes, a number he picked himself, in one cache used by everyone. In Model Context Protocol (MCP) version 2026-07-28, the result of `resources/read`, the method that retrieves a resource's contents, carries two caching hints that replace his guesswork:

```json
"ttlMs": 60000,
"cacheScope": "private"
```

`ttlMs` is how long the client may consider the result fresh, measured in milliseconds, so `60000` means one minute. A `cacheScope` of `"private"` means caches must not share the result across authorization contexts.

Omar changes his cache to take the freshness period from each result's `ttlMs`. For results marked `"private"`, he keeps entries separate per authorization context, so a calendar read under one context is never served from the cache to another.